Two months after shelving a side project, Marek resumes his old Claude Code session and tries to take a file back to an earlier state. The attempt ends with this message:

```
No files were restored
```

A likely cause is age. Claude Code's checkpoints, its restore points for files Claude edits, depend on file snapshots. Claude Code deletes a session's snapshots in the retention sweep, its cleanup of old session data, by default about 30 days after the session last saved one. Rewinding to a checkpoint whose snapshots are gone can fail with that error.

Marek often leaves projects for weeks at a time, so the setting he needs is `cleanupPeriodDays`. Setting it lets him keep snapshots longer, so that `/rewind` has files to restore when he returns to future sessions.